# A Skill Loading, Stage by Stage

The skill-development skill in Anthropic's plugin-dev toolkit describes progressive disclosure, a three-level loading system that skills use to manage context efficiently. The skill itself, one of seven in that toolkit in the anthropics/claude-plugins-official repository, serves as the example. It gives guidance on creating effective skills for Claude Code plugins, and its `SKILL.md` opens with this YAML frontmatter:

```
---
name: skill-development
description: This skill should be used when the user wants to "create a skill", "add a skill to plugin", "write a new skill", "improve skill description", "organize skill content", or needs guidance on skill structure, progressive disclosure, or skill development best practices for Claude Code plugins.
version: 0.1.0
---
```

**Before any request.** The metadata, meaning the name and description, is always in context and runs to about 100 words. These two fields determine when Claude will use a skill, so the guidance asks authors to be specific about what the skill does and when to use it. The description above also follows the recommended third-person form, "This skill should be used when...", in place of "Use this skill when...".

**When the skill triggers.** A user asks to "write a new skill", one of the listed phrases. At the second level the body of `SKILL.md` loads, and its stated size is under 5k words.

**During the work.** Bundled resources form the third level and load as Claude needs them. Their size is described as unlimited, because scripts can be executed without being read into the context window. The guidance calls scripts token efficient and deterministic, while noting that Claude may still need to read one for patching or environment-specific adjustments.